Self-hosted worker deployment for Claude Managed Agents has beta status on two platforms, the Claude API and Claude Platform on AWS. Its beta header is `managed-agents-2026-04-01`. The supported models include `claude-fable-5-2`, `claude-mythos-5-2`, `claude-opus-5-6`, `claude-sonnet-5-6` and `claude-haiku-5-5`. Others on the list are `claude-opus-4-8`, `claude-sonnet-4-6`, `claude-haiku-4-5-20251001` and `claude-opus-4-5-20251101`, along with several more.